A legal operations manager keeps seeing launch memos that end with a note that a privacy assessment is needed, after which nobody starts one. She asks how a review could set that work in motion itself when a feature touches personal data.

The launch-review skill in the product-legal plugin of Anthropic's claude-for-legal repository addresses this directly. If the launch touches personal data, Claude is told to run the privacy triage command:

```
/privacy-legal:use-case-triage [feature]
```

Should that triage return PIA REQUIRED or DPIA MANDATORY, Claude then runs the command that generates the PIA, the privacy impact assessment:

```
/privacy-legal:pia-generation [feature]
```

Here `[feature]` stands for the feature under review. The skill's wording leaves no room for a passive note: "Don't just note "PIA needed" — trigger it." The generation step depends on the triage result, so triage always comes first.